**Q: A colleague said to "grab the llms.txt" for Claude Platform. I've never heard of it. Is that some kind of config file I have to write?**

There is nothing for you to write, because the file is already published at https://platform.claude.com/llms.txt. It is an index of the Claude Platform documentation, optimized for large language models (LLMs). Your colleague is pointing you to a resource made for AI ingestion, meaning that an AI model is the intended reader. Keep in mind that llms.txt is an index. For a concise API guide meant for ingestion by Claude, use the API primer for Claude ingestion at https://platform.claude.com/docs/en/claude_api_primer.